Before the Monday team meeting, Tomás, a regulatory attorney at a bank, needs two lists: policy problems that someone has raised but nobody has fixed, and proposed rules still open for comment.

The `regulatory-legal` plugin in Anthropic's claude-for-legal repository has a skill for each list:

```
/regulatory-legal:gaps
/regulatory-legal:comments
```

The `gaps` skill opens the tracker of gaps that have been flagged and not yet closed. The `comments` skill reviews open NPRM (notice of proposed rulemaking) comment periods, logs decisions and tracks deadlines.

Behind both commands sits gap-surfacer, which the plugin lists as a reference skill. It holds the shared gap- and comment-tracker framework and is loaded by `/gaps` and `/comments`, so the two trackers Tomás brings to the meeting are built on one framework.